More accurate code suggestions, better error detection and a richer understanding of Elixir and Phoenix codebases are the gains that one Claude marketplace listing claims for Claude Code. It ties them to the real-time compiler diagnostics, navigation and analysis supplied by ElixirLS, a language server for Elixir. The listing that makes this claim belongs to the Elixir LS plugin, `elixir-ls-lsp`.